**`tunnel_id` path parameter**

`tunnel_id` is the only path parameter of Rotate Tunnel Token, the beta Claude Admin API endpoint that replaces an MCP tunnel's token. It is a string holding the ID of the Tunnel whose token is rotated, and it fills the placeholder in the URL:

```
POST /v1/organizations/tunnels/{tunnel_id}/rotate_token
```

The endpoint is deprecated in favor of `/v1/tunnels` on the Claude API and will be removed after a migration window.